Lukas writes a Model Context Protocol (MCP) server that summarizes support tickets using the client's language model. He would like extra context to go along with each request, but he cannot tell which clients accept that.

In MCP 2026-07-28 the signal is in `ClientCapabilities`, the object describing what a client may support. A client that supports context inclusion via the `includeContext` parameter declares the `context` sub-field under `sampling` (sampling from an LLM):

```json
{
  "sampling": {
    "context": {}
  }
}
```

When `sampling.context` is not declared, servers SHOULD only use `includeContext: "none"` or omit the parameter, so Lukas checks for it first. A client declaring just `{ "sampling": {} }` falls into that case. This declaration is deprecated, and `sampling` itself is deprecated as of 2026-07-28 (SEP-2577), remaining in the specification for at least twelve months.